A sales rep has a meeting with a large prospect on Thursday and needs a tailored deck, but the design team's queue is two weeks long. Mutiny, a North American software startup, was built for this problem. It helps GTM (go-to-market) teams create the customer-facing assets they need to generate pipeline and close deals: personalized pitch decks, deal rooms and business cases, all generated in the customer's own brand. Instead of waiting on marketing or design, the rep describes what she needs, and Mutiny's AI agents build it. Those agents run on the Claude Platform, and Anthropic's case study of Mutiny presents the product as giving every seller a full creative team.